**Why one Retriever can wrap two different indexes**

A single loop can feed documents to both an embedding-based index and a keyword-based index when the two expose the same methods:

```python
def add_document(self, document):
    for index in self._indexes:
        index.add_document(document)
```

This Python code comes from the `Retriever` class in the Claude Academy course on Claude with Google Cloud's Vertex AI, where it supports a multi-index retrieval-augmented generation (RAG) pipeline. It works because each index offers `add_document()` for storing a text chunk and `search()` for getting back chunks with their scores. The two classes that follow this nearly identical API are `VectorIndex` (semantic search) and `BM25Index` (lexical search).